**Q: We rolled out a skill to everybody, and one of our hooks injects its content into context. Every one of those sessions should show up as usage in the skills analytics API, right?**

No. The Claude API's Get Skill Usage endpoint (`GET /v1/organizations/analytics/skills`, Claude Enterprise plan, `read:analytics` scope) counts a skill as used only when it is explicitly activated. Activation means that the model invokes the skill, or the user invokes it with the skill's slash command, and its instructions are read into context as part of that invocation.

Installing a skill or having it listed as available doesn't count. Neither does content that reaches the context some other way: preloaded, injected by a hook, or read as a plain file. Your hook-injected sessions add nothing unless the skill is also activated in them.